**Many distinct JSON schemas in structured outputs**

An application that sends the Claude API a wide variety of JSON output schemas draws on its organization's share of schema compilation time. If that share runs out, the request is refused, and the remedies are sending fewer different schemas or retrying later. The response has status 429, and the error code that sets it apart is `schema_compilation_rate_limit_exceeded`.